A freelance copywriter who does her bookkeeping in SuperBooks has two questions before connecting it to Claude. Does she need to switch plans, and will her conversations turn into sales pitches? The SuperBooks listing in the Claude marketplace addresses both. It says that the SuperBooks connector, which lets Claude work on her books from her own account, "Works on every SuperBooks plan", so her current plan qualifies. On the second question, the listing states that no purchases are made in-chat and no ads are served. It also states that no images, video or audio are generated, so the connector is not a way to produce a logo or a promotional clip.